# How to attach a staleness warning to a cited document in the Claude API

The Claude API's citations feature lets Claude answer questions from documents you supply and point to the passages behind each claim. It works on all current Claude models. This guide uses the Anthropic Python SDK to tell Claude that an article may be outdated without that note ever being quoted as evidence.

**Step 1: Build the document block.** Put the article in `source.data`, enable citations, and add the optional `context` string. It sits at the top level of the block, next to `type`, `source`, `title` and `citations`, not inside `source`.

**Step 2: Write the note.** The Claude Cookbook citations notebook uses a fictional retailer, PetWorld, and warns that its loyalty article is 12 months old and that the user should hear the content may be wrong.

**Step 3: Send document and question together.** One user message holds both, with the document first.

```python
import os
import anthropic

client = anthropic.Anthropic(api_key=os.environ.get("ANTHROPIC_API_KEY"))
MODEL = "claude-sonnet-5-5"

document = {
    "type": "document",
    "source": {
        "type": "text",
        "media_type": "text/plain",
        "data": "PetWorld offers a loyalty program where customers earn 1 point for every dollar spent. Once you accumulate 100 points, you'll receive a $5 reward that can be used on your next purchase. Points expire 12 months after they are earned. You can check your point balance in your account dashboard or by asking customer service.",
    },
    "title": "Loyalty Program Details",
    "context": "WARNING: This article has not been updated in 12 months. Content may be out of date. Be sure to inform the user this content may be incorrect after providing guidance.",
    "citations": {"enabled": True},
}

QUESTION = "How does PetWorld's loyalty program work? When do points expire?"

context_response = client.messages.create(
    model=MODEL,
    max_tokens=2048,
    messages=[{"role": "user", "content": [document, {"type": "text", "text": QUESTION}]}],
)
```

Claude can draw on `context` while composing its reply, but that text is never available for citation.